Events can go missing for an endpoint that depends on a customer's key, for as long as Anthropic is unable to use that key. The key in question is the one on the organization's Default Workspace, which protects signing secrets, descriptions, and endpoint names. Event types, URLs, and the remaining fields use Anthropic's key regardless. This describes organization webhooks (beta) under customer-managed encryption keys (CMEK) on Claude Platform, where the feature remains usable on the Claude API.